A solo developer building a recruiting assistant prints every tool call to the console in the same format, so he cannot see which ones came from a script that Claude wrote. He would like one clear line for each.

The Python agent in the November 2025 Claude Cookbook example of Programmatic Tool Calling (PTC) offers a pattern. PTC is the Claude API feature in which Claude writes code that calls tools inside the Code Execution environment. The agent detects calls that originate from that code and logs each with the tool's name, once per Tool Use block. When a script from `claude-sonnet-4-6` triggered three `get_custom_budget` blocks, the log read:

```
[PTC] Tool called from code execution environment: get_custom_budget
[PTC] Tool called from code execution environment: get_custom_budget
[PTC] Tool called from code execution environment: get_custom_budget
```

The repeated lines are three distinct calls, one for each employee ID.